**Q: Honestly, I drown in dashboards every Monday. Can the Supermetrics plugin just tell me what to work on this week?**

That is the job of the briefing skill in Supermetrics Ads & Marketing Analytics, a plugin listed in the Claude marketplace. It produces a weekly cross-channel marketing briefing with three parts: the one priority to fix this week, what is working, and what to ignore. Cross-channel here means that it looks across ads, GA4 (Google Analytics 4), Search Console, and your store or CRM (customer relationship management system). The listing gives "weekly briefing" as one of the phrases the skill is used for.